A photographer hands his browser to Claude to update a gallery site. He notices that the 1Password extension's interface has disappeared while Claude works, and he also wonders whether Claude could reach his other saved logins.

What he is seeing is Agentic Mode, a feature of the 1Password browser extension that protects the vault whenever an AI agent controls the browser. When Claude takes over, the extension locks down automatically and its interface is hidden. Claude can use only the logins and one-time codes that he approved for the current task. Everything else in the vault stays out of reach.

Those approvals come through 1Password for Claude, a beta feature for paid plans (Pro, Max, Ultra, Team, Enterprise) that uses Claude Desktop on macOS and requires Claude in Chrome. Agentic Mode itself is on by default in the extension.